# Choosing how to give Claude project information in Claude Code

Claude Code offers a file, CLAUDE.md, and a hook output field, `additionalContext`, for putting information in front of Claude. These questions sort out which to use.

**Does the information ever change?** If it doesn't, prefer CLAUDE.md, the standard home for static project conventions, which loads without running a script. If it describes the present environment or the operation that just ran, use a hook. Typical cases are the active branch or feature flags, a rule that applies only to this worktree or to the edited file, and outside data such as open issues or CI results.

**When should Claude see it?** Context from `SessionStart` and `SubagentStart` lands before the first prompt. `UserPromptSubmit` and `UserPromptExpansion` place it beside the submitted prompt. `PreToolUse`, `PostToolUse`, `PostToolUseFailure`, and `PostToolBatch` place it by the tool result.

**Must it be fresh after a resume?** Choose `SessionStart`. It runs again on resume and reports `source` as `"resume"`, or as `"fork"` with `--fork-session`. Mid-session events such as `PostToolUse` and `UserPromptSubmit` behave differently: `--continue` and `--resume` replay their text from the session transcript for past turns, so old timestamps and commit SHAs stay as they were.

**Does the hook also need to block something?** Then avoid `SessionStart`, `SubagentStart`, and `PostModelSwitch`. These three are context-only: they accept `hookSpecificOutput.additionalContext` and have no blocking or decision control. `SessionStart` takes four more fields, `initialUserMessage`, `watchPaths`, `sessionTitle`, and `reloadSkills`.